One team in Claude Managed Agents (beta) can combine an agent named only by ID, an agent that also needs a version, and clones of the lead agent. Each has its own notation. The ID alone is written as a plain string like `"agent_abc123"`. The versioned agent is an object of the form `{type: "agent", id, version?}`, in which `version` may be left out. Clones of the lead come from `{type: "self"}`, allowed once per roster. All three notations can sit side by side in `subagents.predefined_agents`, the coordinator's roster inside `multiagent`.